Lucía is building an extension for Claude Code in an ordinary folder on her laptop and loads it at launch with `--plugin-dir`. Claude edits her other projects without asking, yet every change to this folder brings up a prompt.

A directory loaded with `--plugin-dir` is a protected path, a location with its own write rule in each permission mode. The reason is that Claude Code reloads and runs a mod's code from that directory when a file changes. Lucía's session is in `acceptEdits`, which prompts for protected-path writes, so she reviews and approves each one.

The same protection covers `~/.claude/dev-mods/`, where Claude saves the mods it writes for the user. If `CLAUDE_CONFIG_DIR` points to another directory, the protected folder is `dev-mods/` inside that directory.